# Decision guide: choosing a Zoom event pattern

"Retrieve Meeting Details and Subscribe to Events", a guide in the partner-built Zoom plugin for Claude (GitHub repository anthropics/knowledge-work-plugins), compares five integration patterns: Webhooks, WebSockets, Meeting SDK, RTMS and Reports API. It rates each on latency, scope, setup complexity and best use. These questions apply its ratings; each arrow shows the order in which plugin skills are chained.

**1. Can the work wait until the meeting is over?** The Reports API fits. Its data is historical, so latency does not apply. It is account-level, low in setup complexity, and best for batch processing and analytics. Only `zoom-rest-api` is needed: get the meeting, then poll reports after it ends.

**2. Is the product an AI transcription or recording bot?** Choose RTMS, the real-time media pattern. Latency is very low and scope is one meeting, but setup complexity is high. The chain `zoom-rest-api` → `rtms` gets the meeting, waits for the webhook, then connects to RTMS.

**3. Are you building in-meeting UI or participant views?** The Meeting SDK is also very low in latency and meeting-specific, with low setup complexity. Follow `zoom-rest-api` → `zoom-meeting-sdk`: get the details, join the meeting, listen to SDK events.

**4. Is it a real-time dashboard with no exposed endpoint?** WebSockets offer low latency across the account at medium setup complexity. With `zoom-rest-api` → `zoom-websockets`, you get the meeting and then filter the WebSocket events.

**5. Is it standard backend processing?** The guide names Webhooks as the best fit.